**How do I stop the desktop app's skills, plugins and connectors from reaching Claude Code in the terminal? We deploy Claude Desktop on 3P.**

Add three keys to Claude Code managed settings, with these values:

```json
{
  "syncClaudeAiSkills": false,
  "syncClaudeAiPlugins": false,
  "disableClaudeAiConnectors": true
}
```

Watch the direction: the two sync keys are `false`, while `disableClaudeAiConnectors` is `true`. This matters with Claude Desktop 20.24353.0 or later on third-party (3P) and Claude Code 2.1.359 or later. There, terminal Claude Code on the same model provider and account loads the user's skills and plugins from Claude Desktop. Unless you use the Enterprise Admin Console, it can load your remote managed MCP servers as well. The three keys together keep all of these out of the terminal.